Anthropic's Zero Trust for AI agents guide advises establishing emergency change procedures in advance. It states that "A two-week change-approval cycle for production patches is itself a security risk," and extends the point to emergency containment actions such as taking a service offline, rotating a credential or blocking a network path. Teams should settle beforehand who can authorize these actions, how fast authorization can happen, and what evidence is required. The guide also says to practice the authorization path so that it is not improvised during an incident.